**Q: I listed `claude-opus-5` in our Claude Code allowlist, so only Opus 5 is permitted. How are people getting Opus 5.5?**

An entry like `claude-opus-5` isn't limited to one version. By default, `availableModels` uses prefix matching, so the entry also permits later releases that extend it, such as Opus 5.5, as soon as Claude Code supports them.

Two managed settings let you hold such a release back. `deniedModels` lists models to block even when `availableModels` permits them, and `availableModelsMatch` set to `"exact"` makes each model ID permit only the version it names. Both require Claude Code v2.1.283 or later, and earlier versions ignore them, so set `requiredMinimumVersion` as well.